**Q: So I updated Claude on my iPhone like I was supposed to, but I can't find it anywhere on my Apple Watch. What now?**

Install it from the phone. When Claude doesn't appear on your Apple Watch, Anthropic's instruction is to install it from the Watch app on your iPhone. Note that this is the Watch app, which is different from the Claude app that you already updated. After installing, open Claude on the watch with your iPhone nearby, which is the usual way to start using Claude for Apple Watch. If your account belongs to an organization, availability is a separate matter: Enterprise had the feature off by default at launch, and some organizations, including those that have enabled HIPAA, can't use it.